**One offboarding tool, two kinds of organization**

A company runs both a Claude Console organization and a Claude Enterprise organization, and a departing employee is an admin in each. The removal can be scripted on the Console side as long as the request carries the right credential, with the caveat that a few Console organizations get a 400 error whatever credential is used. On the Enterprise side it can't be scripted, because the Admin API doesn't remove admins from Claude Enterprise organizations.